**Fast mode: same response, sooner**

Fast mode is the Claude Platform feature for getting the same response written sooner. It serves a different purpose from adjusting thinking, which is Claude's reasoning before it answers. Thinking adjustments address matters such as shallow answers, hidden reasoning or paying for more reasoning than a routine request needs. If none of those apply and the only wish is for the same output to be written more quickly, fast mode is the one to choose.